There is no way to undo one particular connection formed while a company prepares to offer Enterprise Frontier Safeguards (EFS) to customers on Claude Platform. It concerns the organization where the company uses Claude for itself, separately from its customers' traffic. In the Verification Portal (portal.anthropic.com), the setup steps of the **Enterprise Frontier Safeguards** card can create or link that organization, and the permanent connection is this link to the internal organization.